The term *latency* describes how long a Claude model spends on a request, from processing the prompt through generating the output. Several factors can influence it on the Claude API. The size of the model is one, and the complexity of the prompt is another. A third is the underlying infrastructure, both the infrastructure supporting the model and the infrastructure supporting the point of interaction. These factors are examples, and others can also play a part.